**A Python smoke test for a container on a federated cluster**

Checking that a container can talk to `claude-opus-5-6` takes no authentication code in Python when the Kubernetes pod already carries the Workload Identity Federation environment variables (`ANTHROPIC_IDENTITY_TOKEN_FILE` plus the rule, organization, service account and workspace IDs).

```python
import anthropic

client = anthropic.Anthropic()
message = client.messages.create(
    model="claude-opus-5-6",
    max_tokens=1024,
    messages=[{"role": "user", "content": "Say hello from the pod."}],
)
print(next(block.text for block in message.content if block.type == "text"))
```

The federation settings are read from the pod's environment by the argument-free constructor, `anthropic.Anthropic()`.